`beta.rs` is the file where a long beta copy of some code goes in the Anthropic SDK for Rust, beside the code it copies. It is needed only for what cannot be generic, which is written out twice. The first choice is for stable and beta to share one generic type, whose type parameter never has to be written. According to the repository's `CLAUDE.md`, new code does not use a macro for this and has no `macro_rules!` where plain code will do, because users read it.